A wedding planning assistant suggests three venues. The couple types "tell us more about the second one," and Claude asks which list they mean. The app sends only the newest line.

The Claude Messages API is stateless by default, so each request must carry the full conversation history. To continue, add two entries to `messages`: an `assistant` message with the previous response's `content` array, unchanged, and then the next `user` message.

```json
[
  {"role": "user", "content": "Suggest three outdoor venues."},
  {"role": "assistant", "content": [
    {"type": "text", "text": "1. A vineyard 2. A barn 3. A beach"}
  ]},
  {"role": "user", "content": "Tell us more about the second one."}
]
```

The app should copy the whole array rather than extract its text. During tool use, the response's `thinking` and `tool_use` blocks must go back exactly as they came.